**Aren't MCP resources text-only? I need to serve a PNG.**

They aren't limited to text. Resource contents in the Model Context Protocol (MCP) specification version 2026-07-28 can hold either text or binary data, and the field you use depends on which kind you have. Text content goes in a `text` field:

```json
{
  "uri": "file:///example.txt",
  "mimeType": "text/plain",
  "text": "Resource content"
}
```

Binary content, such as your PNG image, goes in a `blob` field as base64-encoded data:

```json
{
  "uri": "file:///example.png",
  "mimeType": "image/png",
  "blob": "base64-encoded-data"
}
```

To serve the image, base64-encode its bytes and place the resulting string in `blob` where the placeholder text appears.